The Data retention page in the Claude Console is where an already added key is attached to a workspace for customer-managed encryption keys (CMEK) on Claude Platform on AWS:

1. Pick the workspace from the dropdown menu at the top of the page.
2. Under **Encryption key**, choose the key and click **Save**.
3. Select the checkbox confirming that you have read the CMEK documentation, then click **Confirm**.

The Console responds with **Workspace settings updated.** The attachment can't be undone.